**We send `speed: "fast"` to `claude-opus-4-8`. I saw a deprecation notice. Once it's removed, will requests just run at normal speed?**

No, they will fail. Fast mode for Claude Opus 4.8 was deprecated on October 30, 2026, with removal set for November 30, 2026. After removal, a request to `claude-opus-4-8` that includes `speed: "fast"` returns an error.

To keep using fast mode, migrate to Claude Opus 5.5. Search your code for places that combine the `claude-opus-4-8` model ID with `speed: "fast"`, since that pairing is what triggers the error. The October 30 deprecation concerns fast mode on Claude Opus 4.8 specifically.